**Q: Last month's Claude Max invoice has the wrong name on it. I assume support can just reissue a corrected copy if I ask?**

They can't. For Claude Pro, Max, and Ultra subscriptions purchased on the web, there is no way to edit the information on an invoice once it is paid and finalized. Anthropic's internal teams are also unable to reissue paid invoices or modify information on previous invoices. What you can change is the information on your account: in Settings > Billing, click "Update" next to your payment method to edit your billing details, and check "Use a different name on invoices" if you want a name other than the one tied to the payment method.